An IT help desk team gave its Claude API agent only read tools: one opens tickets, one reads build logs, and one fetches web pages. They assumed that tools which merely read could not be an attack route.

Prompt injection can happen with any tool. A tool's output can carry text from sources outside the developer's control, such as a ticket, an email, a build log, or a fetched page. An attacker who can influence that text might embed instructions that try to redirect Claude. This is called indirect prompt injection.

Anyone able to file a ticket can therefore put words in front of the help desk agent. The team should treat all tool output as untrusted, keep it inside `tool_result` blocks, and have their code state in each result where third-party text came from.